# Questions and Answers: Helping Claude Find the Right Authorization Server

*For developers of remote MCP servers that use OAuth with Claude.*

**My MCP server logs Claude's first request, but my identity provider logs nothing. Why?**

Claude probably never learned where the authorization server is. It gets that location from the protected resource metadata, a JSON document describing your MCP server. If your `401` response has no `WWW-Authenticate: Bearer resource_metadata=…` header and the well-known paths on the MCP server's origin return `404`, Claude has no metadata to read. The user then sees "Couldn't reach the MCP server," even though the MCP server did receive a request.

**I run both the MCP server and the authorization server. Can I simplify the layout?**

Yes. With control of both hosts, you can place the MCP endpoint and the authorization server behind one custom domain, provided that domain can route `/.well-known/*` as well as your MCP path. This is an alternative arrangement and not a requirement, since Claude also works with an authorization server on a separate host.

**Can I list a backup issuer in case the main one is down?**

Claude won't use it. The `authorization_servers` field of the protected resource metadata must list your authorization server's issuer URL, and when it holds several entries Claude uses the first and doesn't fall back to the others. Put the primary issuer at the top. Given the field below, Claude uses `https://auth.example.com` only:

```json
"authorization_servers": ["https://auth.example.com", "https://backup.example.com"]
```